**True or false: six claims about navigation and mouse input in browser use**

Each claim concerns the browser use tool (`browser_toolset_20260801`), the client toolset in the Messages API whose calls your application's executor runs.

**"`navigate` only takes web addresses."** False. Its `url` input also accepts `"back"`, `"forward"`, and `"reload"` for moving through history.

**"`example.com` without a scheme should be refused."** False. The executor treats it as `https://`. Refusal, through an error result, is for schemes other than `http` and `https`, such as `file:` or `data:`. The API doesn't filter URLs, so the executor must.

**"A navigation result may hold more than text."** True. When the tab's URL or title changed, a `browser_state` block accompanies the short acknowledgment.

**"Only `left_click` supports modifier keys."** False. All five click members (`left_click`, `right_click`, `middle_click`, `double_click`, `triple_click`) accept an optional `modifiers` chord, for instance `"ctrl+shift"` or `"shift"`, held during the click. `double_click` and `triple_click` use the left button, and a triple click typically selects a line or paragraph.

**"Dragging always needs several calls."** False. `left_click_drag` presses at `from`, drags to `target`, and releases, with both given as coordinates. Several calls are for custom drags, where `left_mouse_down` holds the left button at one coordinate and `left_mouse_up` releases it at a coordinate.

**"`scroll_amount` is measured in pixels."** False. It counts scroll-wheel notches, from 1 to 10, and defaults to 3. `scroll` applies it at a viewport coordinate in a `scroll_direction` of `"up"`, `"down"`, `"left"`, or `"right"`. To reach a specific element instead, `scroll_to` takes its reference, a tag such as `[ref_2]`, and brings the element into view.